**TestDino troubleshooting**

The TestDino Plugins README addresses three problems with the TestDino MCP server. When authorization fails, the fix is to sign in with the correct TestDino account. When the server connects but no tools appear, the user should start a new chat, because some clients attach MCP tools only at chat creation. When project access is missing, the user should reconnect with a token that has the correct scope.